A backend engineer at a logistics firm runs overnight jobs in which Claude drafts route summaries. Every call site in his Java code carries the same hand-written loop, which notices that Claude finished its turn too soon and tries to pick the work up again.

The Anthropic Java SDK has a client-side class for this job. Version 3.27.0, released 2026-12-22, added `BetaAutoResumeInterceptor`, which resumes a turn that stops early. It is a feature of the SDK's client, so it is the piece to reach for in place of his repeated loop.

That release also added a related ability to threads in the Java SDK: resuming a turn from its token. Both additions arrived in 3.27.0, so the engineer needs to upgrade to that version or a later one to use them.